Job seekers using a cover-letter coach can tap "adapt this for another employer." The developer implemented that by copying the chat and rewriting the system prompt to name the new company.

With a Claude model that has preserved thinking, such as Claude Sonnet 5.6, that rewrite can invalidate the thinking in the copied turns, so the request fails the prefix check and can get a 400 error. A fork on the Claude API keeps `system`, `tools`, and the shared history unchanged. The branch's instruction goes in its first new user message:

```json
{ "role": "user", "content": "Adapt this letter for the logistics firm." }
```

It can also go in a `role: "system"` message placed after that user message, on a model that accepts system messages.

If the new chat needs a different history, thinking can't move into it. Open that conversation with a summary.